A tag key that the organization hasn't created behaves in a surprising way inside a project tag filter of Claude Platform's Usage and Cost Analytics API (beta, header `analytics-usage-cost-2026-08-24`). An empty entry on such a key matches all usage, so the filter narrows nothing. A value on the same nonexistent key does the opposite and matches nothing. If a report filtered by project tag shows everything, verify that the key is one the organization really created.